**Getting the latest numbers into a Claude document's chart**

Someone who needs current figures in a document chart, for example before a team reads a status update, gets them by asking Claude for two things: retrieve new data from the connected tools, and update the chart with it. The step is necessary because the chart was built from a one-time snapshot. It applies to charts in Claude Docs, the feature for documents that you and Claude write together, offered on paid plans and subject to admin enablement on Team and Enterprise.